**Those bracketed source labels on citations clutter the memo. I figure they can be merged or removed. Any reason not to?**

There is one, and the memo skill in Anthropic's claude-for-legal legal-clinic plugin is firm on it: the source tags must never be stripped or collapsed. The skill's reason is that the tags are the supervisor's fastest signal about which citations to verify. It also says that citations tagged `verify`, meaning `[web search — verify]` and `[model knowledge — verify]`, carry higher fabrication risk than citations retrieved from a research tool, and that they should be checked first.